**Comparing the four colors of the Desert Rose palette**

The Desert Rose theme, part of the theme-factory skill in Anthropic's anthropics/skills repository on GitHub, uses a palette of four colors. Each color has a name, a hexadecimal code and a stated role, and no two share a role.

| Color | Hex code | Role in the theme |
|---|---|---|
| Dusty Rose | `#d4a5a5` | Soft primary color |
| Clay | `#b87d6d` | Earthy accent |
| Sand | `#e8d5c4` | Warm neutral backgrounds |
| Deep Burgundy | `#5d2e46` | Rich dark contrast |

Dusty Rose and Clay differ in standing. Dusty Rose (`#d4a5a5`) is the primary color and is characterized as soft, while Clay (`#b87d6d`) serves as the accent and is characterized as earthy.

Sand and Deep Burgundy differ in function. Sand (`#e8d5c4`) is the warm neutral meant for backgrounds, and it is the only color whose role names a specific part of a layout. Deep Burgundy (`#5d2e46`) is the only color described as dark, and its job is to supply rich contrast.

Read by need instead of by name, the palette answers four questions. The main color of Desert Rose is Dusty Rose. Its accent is Clay. Backgrounds take Sand. Dark contrast comes from Deep Burgundy. In the theme file the entries appear in that same order, each written as a list item such as this one:

```markdown
- **Dusty Rose**: `#d4a5a5` - Soft primary color
```